**The date `2026-10-21` in a service account listing request**

The value `2026-10-21` appears in Anthropic's example curl request for listing an organization's service accounts on the Claude API. It is sent in a header that a caller may include or leave out, named `anthropic-version`. The request goes to List Service Accounts at `GET /v1/organizations/service_accounts`, where the `Authorization` header must carry an `org:admin`-scoped OAuth access token, not an Admin API key.

```
anthropic-version: 2026-10-21
```